**`maxTurns` in a Claude Agent SDK `AgentDefinition`**

The optional number `maxTurns` caps how many agentic turns an agent takes before it stops. On reaching the cap, Claude Code returns what the agent produced and marks that output as partial. The partial marking needs Claude Code v2.1.246 or later. Hitting the limit is not final, since the agent can be resumed to carry on. The value 10 below is only an example.

```typescript
"test-runner": {
  description: "Runs and analyzes test suites.",
  prompt: "You are a test execution specialist.",
  maxTurns: 10
}
```